Claude Sonnet 5.5 and Claude Opus 5.5 were each measured alone at their default effort (`high` and `medium` respectively) on Anthropic's internal agentic-coding benchmark. Claude Sonnet 5.5 scored 77.8% at $0.33 USD per attempt, and Claude Opus 5.5 scored 86.6% at $0.84 USD. That leaves Claude Sonnet 5.5 about 9 points behind at about two fifths of the cost. The runs used a 128,000-token output cap, which cut off none of Claude Sonnet 5.5's attempts.